User IDs beginning with `user_` and a workspace ID beginning with `wrkspc_` appear in nested objects when the Claude API describes a re-enabled key. In the example, `scope` is `{"type": "workspace", "workspace_id": "wrkspc_..."}`, `principal` is `{"type": "user_actor", "user_id": "user_..."}`, and `created_by` is `{"id": "user_...", "type": "user"}`, while `key_type` is the plain string `"user"`. These values come from the example response of Enable API Key, `POST /v1/organizations/api_keys/{api_key_id}/enable`, in the beta organization API.